**Handing off from the Azure administrator to the Claude administrator**

Suppose one person creates the Azure Key Vault key and a colleague then adds it in the Claude Console or in claude.ai as a customer-managed encryption key (CMEK). Once the key exists and Anthropic's service principal has its role, the colleague has to receive the details that the dialog asks for. That handoff consists of three items from Azure: the tenant ID, the name of the key, and the vault URI.